# Comparing Zoom's four authorization use cases

The `zoom-oauth` skill, the authentication reference of the Zoom plugin in anthropics/knowledge-work-plugins, divides Zoom authorization into four use cases. Each one pairs an app type with a grant type, the value that identifies the OAuth flow.

| Use case | App type | Grant type | Industry name |
|---|---|---|---|
| Account Authorization | Server-to-Server | `account_credentials` | Client Credentials Grant, M2M, Two-legged OAuth |
| User Authorization | General | `authorization_code` | Authorization Code Grant, Three-legged OAuth |
| Device Authorization | General | `urn:ietf:params:oauth:grant-type:device_code` | Device Authorization Grant (RFC 8628) |
| Client Authorization | General | `client_credentials` | Client Credentials Grant (chatbot-scoped) |

Only Account Authorization needs the Server-to-Server app type. User, Device and Client Authorization all run on a General app, so the app type alone does not tell those three apart.

Two rows share the industry name Client Credentials Grant, yet their grant types differ. Account Authorization sends `account_credentials`, and the skill recommends it for backend automation on your own account. Client Authorization sends `client_credentials`, is scoped to chatbots, and is the skill's recommendation for an app that is a Team Chat chatbot only.

User and Device Authorization also form a pair, since the skill recommends both for apps built for other users or accounts. A browser separates them. When the device has one, User Authorization applies, with PKCE (Proof Key for Code Exchange) added if the app is a public client, meaning one that cannot keep secrets. When the device has no browser, as with a smart TV or a Meeting SDK device, Device Authorization applies.